Relevance and diversity are two qualities that examples in a Claude prompt should have. A relevant example closely mirrors the actual use case. A diverse set of examples covers edge cases and varies enough that Claude doesn't pick up unintended patterns. Both qualities apply to few-shot prompting, the practice of steering output with a few examples, on current Claude models, including Claude 4.6 and later models and Claude Haiku 4.5.